`created_by` is a nested object in the example response of Get Invite, the beta Claude API endpoint that retrieves an organization invite by ID. It has two fields in that example: `type`, set to `"user_actor"`, and `user_id`, a string with the `user_` prefix.

```json
"created_by": {
  "type": "user_actor",
  "user_id": "user_01WxYzAbCdEfGhJkMnPqRsTu"
}
```